Consolidation in the prospect-intake skill of Anthropic's Claude for Financial Advisors plugin is the job of the main Claude session. The `statement-extract` subagents that read a prospect's files each see just one file, so, as the skill puts it, they "cannot tell that an account in file 3 is the same account as one in file 7." Claude therefore takes their records and does the duplicate detection across the set and the assembly of the single consolidated view itself.